**GitHub, CDNs and telemetry: no network secret attached**

The agent proxy in Claude Code cloud environments adds stored API keys, called network secrets, to requests for matching hosts, but it leaves several kinds of request alone. GitHub requests never get a secret you add, because the GitHub proxy authenticates them instead, so none is needed for GitHub. Requests to some content delivery networks (CDNs) skip the agent proxy and get no secret either. Claude Code's telemetry export also never receives one. The Anthropic API and certain public package registries are excluded as well.